**Q: Zoom redirected back with a `code`. How do I turn it into a token in Node?**

POST it to `https://zoom.us/oauth/token` as a form-encoded body with `grant_type=authorization_code`, the code and the redirect URI. The Express.js OAuth example in the Zoom plugin's authentication guide (Anthropic's knowledge-work-plugins repository) authenticates this request with a Basic header holding the base64-encoded `clientId:clientSecret`:

```javascript
const credentials = Buffer.from(
  `${ZOOM_CLIENT_ID}:${ZOOM_CLIENT_SECRET}`
).toString('base64');

const tokenResponse = await axios.post(
  'https://zoom.us/oauth/token',
  `grant_type=authorization_code&code=${code}&redirect_uri=${REDIRECT_URI}`,
  {
    headers: {
      'Authorization': `Basic ${credentials}`,
      'Content-Type': 'application/x-www-form-urlencoded'
    }
  }
);
```

The example wraps this call in a `try` block. When the exchange fails, the `catch` block logs `error.response?.data` and responds with HTTP 500 and the message "Authentication failed".